When an iOS or macOS app that uses App Attest is retired or compromised, its Claude API access can be cut off in the Claude Console. Tokens already issued stop being valid, devices can't obtain fresh ones, and all bundle IDs registered together are affected. There is no undo: getting access back means setting up another app integration and updating the app with that integration's client ID. The action that does this is revocation of the app integration.